A home-brewing-supply shop logs the reasoning behind each ingredient bundle that its recommender suggests. After an upgrade from Opus 4.6 to Claude Opus 5.6, the bundles still arrive, but the reasoning column holds only empty strings.

The cause is the `display` setting of the Claude API's `thinking` object. On Fable 5/5.1/5.2, Mythos 5/5.1/5.2, Opus 4.7+ and Sonnet 5+, `display` defaults to omitted, which leaves thinking text empty. Summarized thinking text is opt-in on those models, requested by adding `"display": "summarized"`. With the Anthropic Python SDK:

```python
response = client.messages.create(
    model="claude-opus-5-6",
    max_tokens=16000,
    thinking={"type": "adaptive", "display": "summarized"},
    messages=[{"role": "user", "content": "Suggest a starter kit for a wheat beer."}],
)
```

The summary is then in `block.thinking` on the `response.content` blocks whose `type` is `"thinking"`.